A team lead in customer success is writing a short onboarding note on the kinds of requests her staff can make about company data in Claude. Her company uses WisdomAI, a Claude marketplace plugin for answers from governed enterprise data, and its listing gives five uses. A person can ask questions of governed business data. They can follow up in the same line of analysis, as in "Break that down by segment and show the last 4 quarters". They can investigate an open-ended question end to end. They can trace an answer to its definitions and sources. Finally, they can see what is available to them, meaning the data they have access to and the metrics that are defined.